"Error: Permission denied. Cannot write to file." illustrates how an application reports an access problem to Claude when using the Claude API's text editor tool (`str_replace_based_edit_tool`). This example concerns a write, but the same kind of reply fits permission issues with creating, reading or modifying files. The text is returned in a `tool_result` block alongside `"is_error": true`.

```json
{
  "role": "user",
  "content": [
    {
      "type": "tool_result",
      "tool_use_id": "toolu_01A09q90qw90lq917835lq9",
      "content": "Error: Permission denied. Cannot write to file.",
      "is_error": true
    }
  ]
}
```